**Three containers, three sets of logs, and a Claude Platform MCP tunnel that never comes up. Which log is worth reading?**

Open the cloudflared logs before the others. The outbound connection to the tunnel edge is the first of the three layers to diagnose in an MCP tunnel (a research preview feature), ahead of inner TLS and upstream routing.

Two causes are common when the tunnel fails to connect:

- **The token.** `TUNNEL_TOKEN` is absent, has expired, or was copied with a mistake.
- **The network.** A firewall stops outbound TCP/UDP traffic on port 7844 from reaching the tunnel edge.

You may also find warnings about UDP receive buffer sizes in that log. Those are a QUIC tuning hint and do not indicate an error.